Sofia reused her everyday login code for the administrator setup of her inventory connector. Now any employee's normal login can ask for the setup permission, and its token opens the admin endpoint. Express admin setup, part of Enterprise Managed Auth on Claude Team and Enterprise plans, keeps those two paths apart.

In express admin setup, Claude obtains a token with the `ema_issuer:manage` scope and uses it once to send a trusted issuer to the endpoint named in `ema_setup_endpoint`, such as `PUT /ema/trusted-issuer`. Sofia's server must refuse that scope when it appears in an ordinary sign-in. It must also refuse an ordinary sign-in's token when that token is presented at the setup endpoint. She checks both before launch. A refusal at the setup endpoint changes nothing and returns a `4xx` status with `error` and `error_description`.